A mitigation applied by hand to template-managed config lasts only until deployment automation next applies the template. If such a fix is gone a few hours later, the automation has usually overwritten it, so a lasting repair has to be made in the template itself and the manual edit serves as a stopgap. This lesson about config that "reverted itself" is both the fourth first check and a correlation-table row in the deploy-rollout reference of Anthropic's On-Call Kit, where the fictional incidents INC-137 and INC-151 illustrate it.